**Zero results: go straight to setup, or check something first?**

*Q: When my search for a Slack channel comes back with no rows from the Claude Tag API, I treat it as new and set it up immediately. Any reason not to?*

That depends on whether you use a Slack Enterprise Grid. If you do, look for the channel under the Grid's ID before anything else, since your lookup by Slack workspace and channel IDs may have missed it there. If the Grid check finds nothing, or you have no Grid, setting up the channel is the correct move. Setup gives the channel its `slch_` ID, the identifier that settings updates are sent to.

The Claude Tag API is a beta that only Claude Enterprise organizations can use.